# Troubleshooting: collecting an agent's output from Claude Managed Agents

This entry covers retrieving results from a Claude Managed Agents session (beta) through the Files API with the Python SDK. Files that the agent writes to `/mnt/session/outputs/` in its sandbox become available through that API, scoped to the session.

## The session went idle, but the output is not listed

An idle session does not mean that every output has shown up yet. An output file appears in the list shortly after the agent has finished writing it, and this can be a few seconds after the session goes idle. Wait briefly and request the list again.

## You are unsure whether a listed file is fully uploaded

Presence in the list settles the question. Once a file appears there, its upload is complete.

## The list call lacks the beta header

Session files are listed with `GET /v1/files`, filtered by `scope_id` set to the session ID. That filter requires the `managed-agents-2026-04-01` beta header, so call `client.beta.files.list()` and pass the header explicitly:

```python
files = client.beta.files.list(
    scope_id="sesn_abc123",
    betas=["managed-agents-2026-04-01"],
)
for file in files:
    print(file.id, file.filename)
```

The CLI command for the same endpoint is `ant beta:files list`.

## The file is listed, but nothing is on your disk

Listing gives you IDs and filenames. Saving the content takes a download call and then a write:

```python
content = client.files.download(files.data[0].id)
content.write_to_file("output.txt")
```

This fetches the first entry in the list. If the printed filenames show that you want a different one, pass that file's ID to `client.files.download`.